**Q: Which figures in the S&P Global earnings preview are tables rather than charts, and what goes in them?**

Two figures in S&P Global's earnings-preview-beta report template are HTML tables. The first is business segment revenue, with the columns Segment | Latest Q Rev ($M) | % of Total | y/y Change. Its year-over-year change cells are color-coded with the `pos` and `neg` CSS classes.

The second is the competitor comparison table, with the columns Ticker | Company | Mkt Cap ($B) | LTM P/E | NTM P/E | YTD % | 1-Yr %. The row for the subject company, the one the report previews, is highlighted with `highlight-row`, and the returns are color-coded with the same `pos` and `neg` classes.